**Q: I upgraded the Anthropic Python SDK and still can't import `download_all_files` from `anthropic`. Which version has it?**

You are importing from the wrong place. The Claude Cookbook notebook "Claude Skills for financial applications" (published October 15, 2025) takes `download_all_files` from the cookbook's own `file_utils` module, not from the Anthropic SDK. The notebook does require SDK 2.0.0 or later, but for this function you need `file_utils` on your Python path.

The notebook's `create_skills_message` helper sends a beta Skills request to `claude-sonnet-5-5`, then uses the function to save the generated files and returns the tuple `(response, results)`:

```python
from file_utils import download_all_files, print_download_summary

# end of create_skills_message, after client.beta.messages.create(...)
results = download_all_files(client, response, output_dir=str(OUTPUT_DIR), prefix=prefix)
return response, results
```

`OUTPUT_DIR` is the destination folder, and `prefix` is the prefix for the downloaded files.